**Q: Can I add the Claude Tag resources to our existing Anthropic Terraform config and reuse the same provider block and credentials?**

Keep them separate. The `anthropic_beta_claude_tag_*` resources, which call a beta API, manage Claude Tag in Slack for a Claude Enterprise organization. They need an Enterprise Admin API key rather than the credentials that the workspace or Managed Agents resources take. Give them their own configuration or their own provider block, pinned to the Claude Enterprise organization.

If other provider blocks live in the same configuration, set `profile` in each one. Without it, those blocks can pick up the Enterprise Admin API key from `ANTHROPIC_API_KEY`. A `profile` in the block comes ahead of that variable in the credential lookup order.